**Q: I've been assuming that a plan-mode agent in the Claude Agent SDK always returns its plan as response text, so I only read the messages. Is that safe?**

It isn't. Plan mode (`permission_mode="plan"`) has the agent create an execution plan without carrying it out, and the plan can come out in three ways: as direct text, through the Write tool, or in Claude's internal plan directory. Code that captures plans should extract from multiple sources.

The Claude Cookbook's chief of staff agent, configured with `claude-opus-5-5` in Python, has one helper for each route. `extract_plan_from_messages` reads streamed text, `extract_plan_from_write_tool` reads captured Write tool content, and `extract_plan_from_claude_dir` checks recent markdown files in `~/.claude/plans`. These are the notebook's own functions and not SDK features.